The Zoho Show plugin for Claude, a marketplace plugin for creating, editing and managing presentation decks, includes five anchoring tools, meaning tools whose names begin with `createSdkPresentationAnchoring`. Their names end in Align, Distribute, Feasibility, Snap and Status. Written out in full, they are:

```
createSdkPresentationAnchoringAlign
createSdkPresentationAnchoringDistribute
createSdkPresentationAnchoringFeasibility
createSdkPresentationAnchoringSnap
createSdkPresentationAnchoringStatus
```